Members of your organization on claude.ai can receive private plugins without having access to a separate source repository, because each plugin is packaged as organization sync distributes it. To set this up, commit the plugin folders to the marketplace repository, the one containing `.claude-plugin/marketplace.json`. Then give each plugin's entry a relative path beginning with `./` as its source.